**Q: I came across something called "You.com Agent Skills" on claude.com. What is it, and what does it give an agent?**

You.com Agent Skills is a plugin, and it appears in the Claude plugin marketplace on claude.com. It packages a set of You.com agent skills aimed at three kinds of work: searching the web, doing research that comes with citations, and extracting content. If you want an agent to look things up online, produce research backed by cited sources, or pull content out of material it finds, those are the jobs its marketplace listing says it is built for.